**Why swapping only the version string fails**

Editing just the `type` of an older computer use definition and keeping its other fields can break every request. The Claude API answers with `invalid_request_error` whenever the new entry still carries a tool name, a screen width or height, a display number or the old zoom switch. Those fields are `name`, `display_width_px`, `display_height_px`, `display_number` and `enable_zoom`, all from earlier versions of the tool. Removing four and leaving the fifth still fails. All five have to go before Claude's `computer_toolset_20260801` entry is accepted.